**Q: I'm about to try quote-build from the Claude for Manufacturing plugin. Am I right that the customer never sees the hour ranges and variances it works out?**

Yes, that's correct. The customer quote carries prices, and the hours detail stays on the internal sheet that the estimator works from. On that internal sheet, the `quote-build` skill's hours ladder (its ranking of where machine hours come from) requires each operation to carry several things: its rung on the ladder, its path, its cutting-data basis, its setup and run shown separately, a range, and the variance against every other source of hours that exists for the operation. None of those items is passed through to the customer.